Typing from memory, a developer on a construction-bidding tool subscribes an address to an event name that sounds right for "our key works again." The request fails with a `400`.

In the organization webhooks beta on the Claude API, `enabled_events` is the list of event types that an endpoint receives. If the list includes a type that organization webhook endpoints don't accept, the request returns `400`, and the error message lists the accepted types. The developer can read that message and copy the correct name. For a customer-managed encryption key that stops working and later recovers, the list looks like this:

```json
{
  "enabled_events": ["external_key.failed", "external_key.recovered"]
}
```

When the corrected list goes into an update, `POST /v1/organizations/webhooks/{webhook_endpoint_id}`, it replaces the endpoint's entire list, so every wanted type has to appear in it.